**What can travel between two Claude Code sessions**

A finding, a status update or a decision can reach another Claude Code session as long as Claude writes it out as plain text. Nothing more structured makes the trip: the protocol messages used inside an agent team remain inside that team. This restriction is a property of the channel, so it holds on every platform and provider where the feature runs. The feature in question is cross-session messaging, in which Claude finds a target session with `ListAgents` and delivers the text with `SendMessage`.